**Could you sketch the skeleton for rejoining a Claude Managed Agents session that's mid-run? I know Java well, so structure is all I need.**

Three steps share one try-with-resources block: open, list, tail.

```java
try (var stream = client.beta().sessions().events().streamStreaming(session.id())) {
    // 1. stream is open and buffering
    for (var past : client.beta().sessions().events().list(session.id()).autoPager()) {
        // 2. record the id of each past event
    }
    for (var event : stream) {
        // 3. skip recorded ids, handle the rest
    }
}
```

The stream is opened before anything else and buffers while you page through history. Iteration over it begins only when the listing is done. Looping directly with `for (var event : stream)` requires Anthropic Java SDK 3.3.0 or later. During step 2, also answer any `ask` that has no confirmation and no result.